Aiko has inherited a Model Context Protocol (MCP) server that produces written research reports, yet she can find no call to Claude anywhere in its code. She needs to explain to her team where the text comes from.

The server uses MCP sampling, in which a server gets text from a language model like Claude through a connected MCP client. The flow has six steps:

1. The server completes its work, such as fetching Wikipedia articles.
2. The server creates a prompt asking for text generation.
3. The server sends a sampling request to the client.
4. The client calls Claude with the provided prompt.
5. The client returns the generated text to the server.
6. The server uses the generated text in its response.

The call to Claude that Aiko is looking for happens at step 4, in the client.